**Q: Our Enterprise group covers several child organizations. If I share a Claude project with it, does everybody get in? And does hiding the group cut off access?**

Not everybody gets in. A group can span child organizations, but a shared project stays scoped to its own organization. Only group members who also belong to the organization that owns the project receive access.

Hiding the group doesn't lock those members out. After a project is shared with a group, its members can open the project even if the group isn't visible to their organization. Visibility determines who can find the group in the sharing picker; it has no say over who reaches a project that's already shared. Group sharing for classic Claude projects is in beta and limited to Enterprise plans.